**I created an agent through the API and the call succeeded, but I can't find it anywhere in the Console. Where did it go?**

You are probably looking at a different workspace. The launch-your-agent skill explains that the Console shows only the currently selected workspace, while Claude Managed Agents objects live in the workspace that the API key belongs to. The fix has four steps:

1. Go to Settings → API Keys.
2. Find the key you used.
3. Switch to that key's workspace.
4. Open Managed Agents.

To head this off, the skill has founders note which workspace a key belongs to at the time they create it.